MCP Server Cards is an official extension to the Model Context Protocol (MCP) that provides HTTP discovery of server metadata. With it, a client can learn about an MCP server before it connects to that server. The extension is kept in the `modelcontextprotocol/ext-server-card` repository. Its lifecycle stage is Beta, which means that real usage is welcome and breaking changes are documented and expected to be rare. A Beta extension is headed either for the Stable stage or for the core specification, and Server Cards has not yet stated which destination it intends.